**Who at Anthropic do I tell about a bad signature on a transparency log checkpoint? Does it matter which key it was?**

Report it to your Anthropic account representative or to Anthropic support at https://support.claude.com. Either route is fine.

The key makes no difference to how you classify it. A checkpoint is the signed statement that commits to every entry so far in your organization's Access Transparency log (beta, read through the Compliance API). When one fails the signature check, treat that as a verification failure. The rule applies to every key, including the ECDSA key `1dff5fe4` and the ML-DSA-65 key `acf4766b`. A signature line whose name is not your origin, or whose key hash you do not hold, is something a verifier ignores.